**Q: What's the very first thing the research agent's `/fact-check` command does with a claim?**

It takes the claim apart. The first step of the `/fact-check` command, defined in `research-agent/.claude/commands/fact-check.md` in Anthropic's claude-agent-sdk-demos repository, is called claim decomposition, and it gives Claude three instructions. Claude is to break the claim into verifiable components, identify the key facts that need checking, and note any ambiguities in the claim.

The later steps work on those components. Source search is done "for each factual component," the verification assessment gives each component its own verdict, and the DETAILED ANALYSIS part of the final report is a component-by-component breakdown.